A developer shortens the instructions sent to helper agents, then watches them run scripts and report patterns as proofs. The math-olympiad skill, in Anthropic's anthropics/claude-plugins-official repository, says the Agent tool cannot enforce tool restriction. Subagents get the full tool set, so the prompt is the only mechanism and must be used verbatim. It begins:

```
NO COMPUTATION. Do not use Bash, Python, WebSearch, Read, Write, or any tool that runs code or fetches data. Numerical verification is not a proof step. "I computed n=1..10 and the pattern holds" is not a proof.
```

The second paragraph allows a StructuredOutput or similar return-mechanism call, because it reports work rather than doing it. The skill warns that omitting these paragraphs produces subagents that grind Python for 30 iterations and confidently get wrong answers. A pattern that fits n≤10 but fails at n=100 is not a proof.